**Redact a Memory Version (Claude API, beta)**

Redact a Memory Version is the beta endpoint of the Claude API that redacts a single version inside a memory store. A memory version is one entry in a memory's history, recording one change. The endpoint uses the POST method, and its path names both the store and the version, ending in `/redact`:

```
POST /v1/memory_stores/{memory_store_id}/memory_versions/{memory_version_id}/redact
```

A request to this route can carry the beta header `anthropic-beta: agent-memory-2026-07-22`, and the response is the memory version object.